**Deciding which emails to answer first**

Some messages arrived over the weekend, some older threads are about to turn urgent, and a colleague may be unable to proceed without a reply. To separate these from mail that can wait, a user can ask Claude for an email triage of their Outlook inbox during weekly planning. With access through the Microsoft 365 connector, Claude groups the messages by priority, for example into ones to answer today, ones to handle this week, and ones to batch for later.